"Prompting Claude Sonnet 5.5" is the Anthropic guide to how Claude Sonnet 5.5 differs from Claude Sonnet 5 for prompt writers. It covers eleven areas: effort calibration, initiative and scope, running without up-front thinking, JSON output on reasoning tasks, user-facing progress updates, tool use in chat, mid-turn user messages, verification on coding tasks, tool-call handling, complex visual inputs, and safeguard refusals.